An IT administrator at a logistics company limits which services developers' laptops may use to reach Claude. One developer points Claude Code at an alternate host and is refused, while a teammate with a slightly different URL gets in.

The difference comes from pins. Claude Code's managed `allowedProviders` setting (v2.1.285 or later) lists the services a machine may reach Claude through. A pin is an endpoint variable's value set in a managed `env` block. Whenever a session sends a provider's traffic somewhere other than that provider's own service, Claude Code compares the session's value with the pin and admits the session only when the two are the same.

The teammate's URL matched the value in the managed `env` block, and the refused developer's did not. That developer needs the pinned value, or the administrator has to change the pin.